# House rules: what not to customize in an EFS bucket setup

These rules cover Amazon S3 customer-owned storage for Enterprise Frontier Safeguards (EFS, beta), set up from the Claude Console's **Connect storage** dialog.

**Run the dialog's command as shown.** That keeps the external ID and role names right. A stack name that doesn't match `RoleDigest` halts a CloudFormation deploy immediately with an `Fn::Select` error and no changes, so rerun the unedited command. If you were updating a differently named stack, keep it as it is and contact your Anthropic account team.

**Undo edits the prescribed way.** For a changed organization ID, run the dialog's command again. Should Terraform stop over the changed ID, its message names what to add. On CloudFormation, a changed `RoleDigest`, or a changed organization ID with a stack name unlike the dialog's, calls for inspection first: **Created time** on **Stack info** and `BucketName` on **Outputs** of the stack whose deploy succeeded.

**Never add `--debug`.** Its output can contain your AWS session token. Use the stack's **Events** tab or the two read-only commands under the deploy command in **Create in AWS**, and send unclear output in full to the account team.

**Grant team access in your users' IAM policies.** The resources that the setup file creates stay unchanged. Reading Transcripts and Safety Cases takes `kms:Decrypt` on the key, `s3:GetObject` under `transcripts/`, `review-cases/`, `review-responses/`, `review-summaries/` and `review-notices/`, and `s3:ListBucket` with an `s3:prefix` condition for those prefixes. Grant no other prefix. Earlier versions add `s3:GetObjectVersion` and `s3:ListBucketVersions` with the same limits.

**Keep the default encryption on responses.** Writers also need `s3:PutObject` on `review-responses/*` and `kms:GenerateDataKey` on the key. Anthropic can't read a response under another KMS key.